Over two years of freelance web work, Dana has collected a notes file of prompt tricks. Some help and some contradict each other, and none tell her how to think about a whole project. She wants an organized way to work with AI from the first client conversation to launch.

The 4D Framework, taught in the Claude Academy course AI Fluency for Builders, supplies that structure. It consists of four interconnected competencies: Delegation, Description, Discernment and Diligence. The course applies them to real builder tasks, from framing a customer problem to shipping a product. With Delegation, Dana decides what to hand to AI and what judgment stays hers. With Description, she turns a user need into a precise instruction. Discernment has her evaluate what AI produces, and Diligence has her own what she ships, including the call to ship it, fix it or stop it.